**We queue pending agent actions for a reviewer who may take a day. Could a call disappear before she gets to it, and is the action then guaranteed not to run?**

It can be closed first, and there is no such guarantee in a self-hosted sandbox. With async tools in Claude Managed Agents (beta), a call that waits on you belongs to a script that the agent started. The server closes the call when it ends that script, or when you update the agent's tools on the primary thread and remove the call's tool. If you host the sandbox yourself, a worker can still run the closed call, such as the next time it claims the session, so don't count on the close to prevent the action there.